**How to go from the Claude Skills Cookbook to a first custom skill**

Anthropic's Claude Skills Cookbook teaches Skills, which are organized packages of instructions, code and resources that Claude loads dynamically for specific tasks. These steps lead from setup to a skill of your own.

1. Gather the prerequisites: Python 3.8 or higher, an Anthropic API key, and Jupyter Notebook or JupyterLab.

2. Clone the repository and move into the cookbook's directory.

```bash
git clone https://github.com/anthropics/claude-cookbooks.git
cd claude-cookbooks/skills
```

3. Note the terms. The MIT License covers this cookbook, and its README points to the LICENSE file for the details.

4. Begin with `notebooks/01_skills_introduction.ipynb`, the notebook that the README recommends opening first.

5. Lay out the custom skill. Only `SKILL.md`, which holds the instructions for Claude, is required. The `scripts/` folder for Python or JS code and the `resources/` folder for templates and data are optional.

```
my_skill/
├── SKILL.md           # Required: Instructions for Claude
├── scripts/           # Optional: Python/JS code
│   └── processor.py
└── resources/         # Optional: Templates, data
    └── template.xlsx
```

6. Work through `notebooks/03_skills_custom_development.ipynb` to learn more about building custom skills.

7. Read the two Claude support articles that the cookbook's README links. "How to create a skill with Claude through conversation" is an interactive skill creation guide, while "Teach Claude your way of working using Skills" serves as a user guide for working with Skills. Both are hosted at support.claude.com.

Anyone who wants to contribute back to the MIT-licensed cookbook will find the guidelines in CONTRIBUTING.md.